In a Claude Messages API request to `POST /v1/messages`, the URLs that the web fetch tool may fetch can come from three places: client tool results, server tool results and user messages. All three count unless the request says otherwise. To narrow them, add the optional `url_sources` object to the web fetch entry in `tools` and set `client_tool_results`, `server_tool_results` or `user_input`. Leaving the whole object out keeps every source active. This entry counts user messages and switches off both kinds of tool result:

```json
{
  "type": "web_fetch_20260209",
  "name": "web_fetch",
  "url_sources": {
    "client_tool_results": {"type": "none"},
    "server_tool_results": {"type": "none"},
    "user_input": {"type": "all"}
  }
}
```